Whenever a ski resort redeploys its TypeScript backend, the trail-report agent appears to freeze. The hand-written loop that follows the agent's events dies with the old process, and nothing picks the session up again.

A stream in Claude Managed Agents (beta) delivers only events emitted after it opens, so a simple loop misses whatever happened during the gap. For production clients in Python, TypeScript, or Go, the SDK's tool runners are worth considering, because they reconnect for you.

Reconnecting in your own code is also possible. On a paused session, `stop_reason.event_ids` on the latest `session.status_idle` event lists the calls to answer. A call that you already approved still shows `ask`, so check the session's events for your confirmation before sending another. In a session with async tools, that list can be incomplete.